The Velocity for Shopify plugin for Claude includes a connector. Under "What's included", its Claude marketplace listing shows a connector named Velocity, which connects to `api.velocity.shop`. The plugin as a whole is for managing sales reps, teams, customer ownership and commissions in Velocity for a Shopify store.